**What can I read back from an `anthropic_beta_organization_webhook` after apply? I mostly want the ID and timestamps.**

Both are available as read-only attributes in the Anthropic Terraform provider. `id` is the ID of the webhook endpoint. `created_at` records when the endpoint was created and `updated_at` records when it was last changed, and both timestamps are strings in RFC 3339 format. The resource has two further read-only attributes: `state`, which says whether deliveries are sent to the endpoint, and `disabled_reason`, which says why Anthropic disabled it automatically.